A freelance developer named Tomás is adding a button that saves yoga classes for a studio whose sessions run on the Zoom Video SDK for Web. Before writing any code, he wants to know what has to be true of the studio's account and of the instructor who will press the button.

The cloud recording guide in the partner-built Zoom plugin, part of Anthropic's knowledge-work-plugins repository, lists two prerequisites. First, cloud recording must be enabled on the Zoom account. Second, the user must have recording privileges, which the guide says typically means the host or a manager. One condition concerns the account and the other concerns the person, so Tomás has two separate things to confirm with the studio: that cloud recording is turned on for its Zoom account, and that instructors join their classes with recording privileges.